Closing the chat window while waiting on Anthropic support costs nothing, because each answer is delivered in two places. One copy goes by email to the address of the Claude account the user was signed in with at the start of the conversation, and a reply to that email carries the same conversation forward. The other copy stays in the support messenger, where the exchange began.